A developer at a software reseller builds a tool that reads Claude spending caps for different customers. For one customer the call fails with HTTP status 400, and her tool logs only "bad request", which gives the support team nothing to act on.

The response body carries more detail. When the Claude API's List Spend Limits endpoint, `GET /v1/organizations/spend_limits`, fails with its own error code, that code is the value of `error.details.error_code`. The code specific to this endpoint is `organization_type_not_supported`, and it comes with HTTP status 400.

Her handler should read `error.details.error_code`, compare it with `organization_type_not_supported`, and log it by name. It still needs a fallback branch, because the endpoint, like any method, can also return the general HTTP errors. List Spend Limits is in beta, so requests must send `spend-limit-reads-2026-09-26` in the `anthropic-beta` header.